**Design note: context strategy for a Python refactoring agent**

*Goal.* The agent uses the Claude Python SDK, v1.0 or later, with Claude Opus 5.6, and edits enough files that a run would overflow the context window.

*Rejected: client-side SDK compaction.* That feature has Claude summarize the conversation once token usage grows too large and then replaces the whole history with the summary, which lets long tasks continue. It is unavailable to us, because the Python SDK removed `compaction_control` in v1.0. Porting to C#, Go, Java or PHP would not help, as their tool runners lack it too.

*Chosen: tool result clearing plus the memory tool.* Clearing is a server-side context editing strategy (beta) that removes old tool results instead of summarizing them. Memory files hold what Claude needs afterward, such as a record of finished changes. One request enables both:

```python
response = client.beta.messages.create(
    model="claude-opus-5-6",
    max_tokens=4096,
    messages=[{"role": "user", "content": "Hello"}],
    tools=[{"type": "memory_20250818", "name": "memory"}],
    betas=["context-management-2025-06-27"],
    context_management={"edits": [{"type": "clear_tool_uses_20250919"}]},
)
```

The agent's file tools will be added to `tools` next to the memory tool.

*Risk.* The API does not warn Claude Opus 5.6 (or Claude Sonnet 5.6) to save information ahead of clearing. Our tests need to show that Claude writes what it needs in time.

*Mitigation.* Should testing reveal that Claude loses needed output from a particular tool, we name that tool in the strategy's `exclude_tools` option. Its results then stay for good, at the price of the context they continue to consume. Teams reusing this design should spell the option `excludeTools` in Java and PHP, and `ExcludeTools` in C# and Go.